The `egress.clusterCIDRs` list, part of the values for the sandboxes install of self-hosted Claude Managed Agents on Kubernetes, is how you block the cluster's API endpoint. That endpoint usually has a public address, and the documented install allows sandboxes onto the public internet, so they could reach it. On Google Kubernetes Engine (GKE), this command prints the address to list, once `my-cluster` is replaced by your cluster's name:

```bash
gcloud container clusters describe my-cluster --format 'value(endpoint)'
```